**Roles required for CMEK with Google Cloud KMS**

Setting up customer-managed encryption keys (CMEK) with Google Cloud KMS calls for a different role in each product:

- Claude Platform: Organization Admin.
- Claude Enterprise: Owner or Primary Owner.
- Claude Models on Google Cloud (Anthropic managed): the `roles/claude.admin` IAM role, in place of Organization Admin.

For Claude Models on Google Cloud (Anthropic managed), the prerequisites listed for Claude Platform apply, along with those tied to no particular product. The Claude Console is opened from Google Cloud in that case.